HubSpot, Amplitude and Google Drive are the Claude connectors recommended in the Claude Academy setup for marketing teams, where a connector gives Claude access to a tool the team already uses. HubSpot and Amplitude come first, then Google Drive. HubSpot supplies email results and campaign data, Amplitude supplies sign-ups and product numbers, and Google Drive holds past launch decks, published posts and metric definitions. There is also a Canva connector for designs and templates that the team keeps in Canva.